The stream-based agentic runtime, the digital world model, and primed reasoning are the three technologies behind Netomi's Agentic Digital Experience (ADX) product. The runtime keeps interpreting the customer's visit, the world model is a structured graph of the brand, and primed reasoning works through much of the brand's complexity in advance. Netomi CEO Puneet Mehta said the three together deliver sub-second adaptations of the digital experience at less than 10% of the cost of running the full website through a frontier model live.